**Our Windows machines have no sandbox. With `blockReadsOutsideWorkingDirectories` on, will every command that reads outside the project prompt first?**

Only some will. In a Claude Desktop Code session without a running sandbox, a shell command needs approval in two cases: Claude Code recognizes it as reading outside the working directories (the session's folder plus any allowed roots), or Claude Code can't analyze its command line.

Claude Code has no view of what a script or program reads once it is running. A command like this can therefore read outside the working directories without a prompt, whenever the permission mode or permission rules allow it:

```bash
python3 report.py
```

The key requires Claude Desktop 1.46388.1 or later and Claude Code v2.1.257 or later.